**The `tool_used` grader in Claude Code plugin evals**

`tool_used` is a grader type, meaning a pass/fail check, in suites run by `claude plugin eval` (Claude Code v2.1.269 or later). It takes `tool`, `input_match`, `min` and `max`. The grader counts calls to `tool`, keeping only those whose JSON-encoded input matches the `input_match` regex when that optional key is set, and passes if the count lies between `min` and `max`. `min` defaults to 1 and `max` is unlimited by default. Asserting that a tool was never called requires both `min: 0` and `max: 0`.

```markdown
---
type: tool_used
tool: Read
input_match: "README"
min: 1
max: 3
---
```